**Blocked although the headcount looks low enough**

Samuel coordinates volunteers for a nonprofit. His script has stopped adding people to the group's Anthropic organization, yet his count of people who have joined is below the cap he was told about.

The response from the Claude API's Create Invite endpoint, `POST /v1/organizations/invites`, explains the gap. It has HTTP status 400, and `error.details.error_code` is `org_member_limit_exceeded`. This code means that the organization has reached the member limit that Anthropic set for it.

Pending invites count toward that limit. An invite is pending when the `status` field of its `OrganizationInvite` object is `pending`. Samuel sent a large batch last week that many volunteers have not yet accepted, and those invites take up room just as members do. To compare his numbers with the limit, he adds pending invites to current members.